For converting cell counting exports to Allotrope format, the file type and the allotropy Vendor enum value depend on the instrument. Files in .csv are listed for Revvity Matrix (`REVVITY_MATRIX`) and Beckman Coulter Vi-CELL BLU (`BECKMAN_VI_CELL_BLU`). The two ChemoMetec entries, NC-View (`CHEMOMETEC_NC_VIEW`) and NucleoView NC-200 (`CHEMOMETEC_NUCLEOVIEW`), use .xlsx. Three types, .txt, .xls and .xlsx, are given for Beckman Coulter Vi-CELL XR (`BECKMAN_VI_CELL_XR`). These five native parsers form the cell counting list of the instrument-data-to-allotrope skill, which ships in Anthropic's Bio-Research plugin.